The same spreadsheet-formula helper request succeeds with `claude-sonnet-5-6` and returns a 400 error with `claude-opus-5-6`. The developer compares the two bodies and finds only the model ID differs. His company's account is set up so that its data isn't retained.

That account setup is a zero data retention (ZDR) arrangement, and it is the first thing to examine. Claude Opus 5.6 and Claude Fable 5.2 (`claude-fable-5-2`) require 30-day data retention, while Claude Sonnet 5.6 doesn't. The Claude API returns a 400 error when a configuration doesn't meet a model's data retention requirements.

Some organizations qualify to use these two models with ZDR, so having an arrangement doesn't settle the question either way. An organization with ZDR, or one that uses a cloud platform, should check the model-specific data retention requirements before it calls Claude Opus 5.6 or Claude Fable 5.2.